Before a script can add a value to a project tag key's list through the Claude Admin API, it has to hold the right credential. The key must be an Admin API key, it must be organization-level, and it must have the scope named `write:project_tags`. A key meeting those three conditions is accepted by the Add Project Tag Value endpoint, one of the beta project tag endpoints available to eligible Claude Enterprise organizations.